**Cache misses after a very long turn**

A Claude API conversation that has been hitting the prompt cache can miss its earlier entry after one turn adds more than 20 positions. Block count and position count differ: consecutive `tool_use` blocks count together as a single position, and so does a run of `tool_result` blocks. For turns that still pass 20 after this collapsing, explicit breakpoints, meaning `cache_control` markers on chosen blocks, are a better fit than automatic caching through the top-level field. The limit behind this behavior is the 20-block lookback window.